**The `'manual'` permission mode alias in the Claude Agent SDK for TypeScript**

`'manual'` is a second name for the `'default'` permission mode in the Claude Agent SDK for TypeScript. Version 0.3.200 added it as an accepted alias in SDK inputs, so a program that supplies `'manual'` where a permission mode is expected gets the `'default'` mode. The alias did not introduce a separate mode: both strings select the same one.